# Maximum content size in MB (Console setting)

**Maximum content size in MB** is the Console field that sets the OpenTelemetry span content limit for a Claude API trace destination, which is how much prompt and response content each span can hold. It sits under **Advanced** in the **Traces** section. When you add the destination, first set **Span content** to **Full content**, the mode that includes prompts and responses, and then enter the size in this field.